**Reconciling a month of Claude Opus 4.7 usage, line by line**

An analyst has a month of synchronous Claude Opus 4.7 token counts and wants to rebuild the cost by hand. Prices are quoted per MTok, meaning per million tokens. Prompt caching adds three lines: two kinds of cache write (5-minute and 1-hour) and cache reads.

| Line | Tokens | Rate per MTok | Cost |
| :-- | :-- | :-- | :-- |
| Input | 40M | $5 | $200 |
| Output | 8M | $25 | $200 |
| 5-minute cache write | 4M | $6.25 | $25 |
| 1-hour cache write | 2M | $10 | $20 |
| Cache read | 100M | $0.50 | $50 |
| **Total** | | | **$495** |

Had the input and output gone through the Batch API, its 50% discount would have cut each $200 line to $100.

The analyst's forecast came in low because it converted words to tokens at about 750k words per million tokens. That ratio describes models released before Claude Opus 4.7. The current tokenizer, introduced with Claude Opus 4.7, fits roughly 555k words (2.5M Unicode characters) into the model's 1M-token context window. A 3-million-word archive therefore comes to about 5.4M tokens where the old ratio predicted 4M.

One more cell needs a warning before anyone reuses the sheet for a different model. The $0.50 cache read equals 10% of Claude Opus 4.7's $5 base input price, but that percentage changes by model. It is 5% on Claude Opus 5.6, Claude Opus 5.5, Claude Sonnet 5.6 and Claude Sonnet 5.5. It is 2.5% on Claude Fable 5.2, Claude Mythos 5.2, Claude Fable 5.1 and Claude Mythos 5.1. The formula needs a per-model rate.